After Claude Code reports that a flaky test is fixed, Hannah, a QA engineer, wants to know what it actually did. Her habit is to ask Claude for a recap and then compare file timestamps by hand.

The record already exists in the session. Claude Code acts through tools, which are capabilities Claude can invoke: reading a file, editing, running bash and searching the web are examples. Each tool call appears in the transcript, so the user can see exactly what happened.

Hannah can scroll back and look at the calls themselves to learn which files Claude read, what it edited and whether it ran the test in bash. Ctrl+O expands to the verbose, full transcript view, although shortcuts vary slightly by terminal and IDE.